Searching Claude Platform's admin endpoints for the word "bucket" leaves a developer at a restaurant inventory product empty-handed. She needs a nightly report of which storage buckets each of 34 restaurant groups has registered.

The Admin API uses a different name: buckets registered for Enterprise Frontier Safeguards (EFS) are called External Storage. One authenticated endpoint lists them:

```
GET /v1/organizations/external_storage
```

To narrow the list to particular customers, she passes their user profile IDs, such as `uprof_011CZkZCu8hGbp5mYRQgUmz9`, in the `user_profile_ids[]` filter. The filter takes up to 10 IDs, so 34 restaurant groups need four filtered calls: three with 10 IDs and one with 4. The report should also drop blank IDs unless it wants the company's own storage, because an empty entry in the filter matches storage that the calling organization holds itself.